A technical lead at a fast-growing software company has been burned before by buying through a middleman: features arrived late, and two vendors pointed at each other when something broke. He asks whether reaching Anthropic's models through Amazon's cloud carries the same risk.

Avinash Vishwakarma, a Chief Architect quoted on Anthropic's Claude on AWS page, described his company's experience with Claude Platform on AWS, a Claude API option. He said it gave them "the canonical Anthropic API with AWS as the access layer," and so full feature parity and day-one access to new model capabilities. On support, he said it had been one of the best parts and "felt like one team across both companies, not two separate relationships." He called that collaboration during scale-up rare and a big reason his company had kept moving fast.